**A quick check from the terminal**

Nadia staffs the help desk at a law firm. A paralegal says a colleague's Plugin was shared with her, and Nadia wants to check without writing a program. One curl call to List Plugin Shares in the Claude Plugins API does it:

```bash
curl https://api.anthropic.com/v1/organizations/plugins/$PLUGIN_ID/shares \
    -H 'anthropic-version: 2026-10-21' \
    -H "Authorization: Bearer $ANTHROPIC_API_KEY"
```

`$PLUGIN_ID` holds the Plugin's ID, prefixed `plugin_`. `$ANTHROPIC_API_KEY` holds an accepted credential, such as an Admin API key with the `read:plugins` scope, sent as a Bearer token. The `anthropic-version` header is required here because the request omits `anthropic-beta`. The response lists the owner's shares, most recently granted first. The call works for member-owned Plugins in Claude Enterprise organizations, and an organization-owned Plugin returns 404.